**Q: Suppose CAISey wraps up an answer by offering more detail or asking whether I'd like another search. When the Claude for Financial Advisors plugin is the one asking, should Claude take it up on that?**

It should not. Anthropic's Claude for Financial Advisors plugin, in `providers/cais/ask-caisey.md`, tells Claude that a question CAISey ends an answer with, offering more detail or another search, is not answered. CAISey is CAIS's assistant, which the plugin asks about a client's alternative investments or about a fund through the `ask_caisey` tool. Only one question from CAISey gets a reply during a read: the one where it lists households whose names match and asks which is meant.